Traces for Claude calls vanished from the monitoring dashboard of a freight-quoting service the day it upgraded its Python dependencies. Requests still succeed, but the tracing library, which works by patching `httpx`, records none of them.

Version 1.0 of the Anthropic Python SDK, released August 20, 2026, moved its HTTP layer from `httpx` to `httpx2`, a maintained, API-compatible fork. Applications that rely on tracing or mocking libraries that patch `httpx` should make one call at startup:

```python
import httpx2

httpx2.alias_httpx()
```

The team should also look at how the service customizes networking. In v1.0, a custom `http_client`, a `Timeout`, or a transport object must be built from `httpx2` instead of `httpx`. Code that uses the SDK's `DefaultHttpxClient` helpers needs no edits, because those helpers were unchanged in the release.